**Q: I like that Claude Duet messages me on its own, but half of its updates are about newsletters I don't care about. Am I stuck with that?**

You aren't. Claude Duet (research preview) lets you say what you want to hear about and how often, and you do it with an ordinary message. To cut the noise, try: "Leave newsletters out of my updates. I only want to hear about email that needs a reply from me."

It works for asking for more as well. After a useful alert, you could write: "Whenever a date changes, tell me, and also tell me what else it affects." Claude Duet can save notes about your preferences, so it becomes more tuned to you over time.